Code intelligence, diagnostics and formatting for C and C++ code in Claude Code can come from a language server called clangd. Anthropic offers that server to Claude Code through a plugin kept in the GitHub repository `anthropics/claude-plugins-official`, the home of Anthropic's own plugins. The plugin is named clangd-lsp, and anyone looking for its README in that repository will find it in the directory `plugins/clangd-lsp`.